Workspaces are the dividing line for partial use of Enterprise Frontier Safeguards (EFS) on Claude Platform. Since EFS, the beta Zero Data Retention offering for eligible organizations, applies to every request in a workspace once it takes effect, an organization that wants it for only some traffic puts that traffic in one workspace and the rest in another. Routing depends on what the caller sends: the Developer API key or the workspace ID determines which workspace a request uses.